**The user said yes, so why hasn't the Managed Agents custom tool started?**

A yes at the prompt is not the trigger. Anthropic's Python reference tool loop for Claude Managed Agents (beta) treats approval and execution as two steps. The first sends a `user.tool_confirmation` carrying `tool_use_id` and a `result` of `"allow"` or `"deny"`. The second waits for the session's events to show that confirmation as a processed `allow`. While it is merely queued the server may drop it, so the loop (Python 3.11 or later, `anthropic` 2.19.0 or later) ignores it until it has `processed_at`.

```python
if event.processed_at:
    seen.add(event.id)
elif event.type == "user.tool_confirmation":
    return
```